X Ads by Markifact is a plugin listed in the Claude marketplace. It lets users create, manage and report on X Ads, also known as Twitter Ads, from within Claude. The listing describes the plugin as working through Markifact's X Ads (Twitter Ads) MCP, and it states that every change waits for the user's approval.